Which platforms accept a `status: "running"` tool result for the widest range of Claude models? Four do so for the same 14: Claude Haiku 5.5, Sonnet 5, Sonnet 5.5, Sonnet 5.6, Opus 4.8, Opus 5, Opus 5.5, Opus 5.6, Mythos 5, Mythos 5.1, Mythos 5.2, Fable 5, Fable 5.1, and Fable 5.2. They are Microsoft Foundry hosted on Anthropic, the Google managed and the Anthropic managed versions of Claude Models on Google Cloud, and the Claude API. That status leaves a slow tool call open until a later result ends it, which is how async tools work on the Messages API.